Source code is a supported file category for Claude Managed Agents (beta) agents. It covers Python (`.py`), JavaScript (`.js`), TypeScript (`.ts`), Go (`.go`) and Rust (`.rs`), and other languages as well. A code file is provided like any other input, by uploading it and mounting it in the session's sandbox. This Python SDK call uploads one through the Files API, which Amazon Bedrock sessions do not use to get files:

```python
file = client.files.upload(file=Path("main.py"))
print(f"File ID: {file.id}")
```